**Claude Code GitHub Action: first step for authentication errors**

The Claude Code GitHub Action authenticates to the Claude API with an API key or an OAuth token. When a run reports an authentication error, begin with the credential itself and test it on your own machine with the Claude Code command:

```bash
claude
```

Move on to debugging the workflow after that local test confirms the key or token is valid. Amazon Bedrock, Google Cloud's Agent Platform, and Microsoft Foundry setups have separate troubleshooting guidance.